**Prefills for avoiding bad refusals**

Refusal-avoidance prefills were partial assistant messages that developers supplied to steer Claude around unnecessary refusals. They are not an option on the last assistant turn with Claude 4.6 and later models or Claude Mythos Preview, where such requests return a 400 error. These models are much better at refusing appropriately, so the migration is small: drop the prefill and write a clear prompt in the `user` message, which should be sufficient.